An agent that works a problem out by reasoning when you expected a tool call is showing a known tendency of Claude Opus 4.8, one that usually improves outcomes. To shift the balance toward tools, particularly for knowledge work, raise the effort parameter, the setting that governs capability versus token spend. Agentic search and coding workloads show substantially more tool usage on Claude Opus 4.8 once effort is at `xhigh` or `high`.